**Requesting a data export or a Primary Ownership transfer**

Holding the Owner role is not enough to request a data export on a Claude Team or Enterprise plan, and it is not enough to request a transfer of Primary Ownership. The Admin and User roles are also excluded from both. Each of these requests has to come from the single account in the organization that is the Primary Owner.